# Decision guide: read-only or read-write for a Claude Enterprise connector

A connector gives Claude access to another application, such as a drive, a wiki or a ticket tracker. In Claude Enterprise, an Owner or Primary Owner settles two things for each one: which groups get it, and at what depth. Depth means read-only or read-write, decided per tool where the connector offers that choice. The decision is a judgment about risk, and one question drives it for every connector: **which group's work needs write access every week?**

## If no group needs weekly writes

Choose read-only, and scope the connector to the groups whose work lives in that system. Most organizations land here. Two reasons support it:

- Read access pays off straight away, because fetching a document or searching a tracker is valuable without anything else.
- You avoid deciding what Claude may change in your systems while you are still learning what members do with the new reach.

To hold a connector read-only, set its write and delete tools to Blocked. The other two settings for those tools are Always allow and Needs approval.

## If a group does need them

Choose write access, phased in with sign-off, but only when both of these conditions hold:

1. The group's workflow clearly needs Claude writing into the system, for example filing tickets or updating pages.
2. The group's risk owner, the person accountable for data risk, is comfortable with it.

Even then, the group does not begin with write access. It starts read-only like every other group, and write access follows after the need has shown itself and the risk owner has signed off. If either condition is missing, the group stays on the read-only default.